**Harvey in the Claude marketplace**

Harvey has a listing in the Claude marketplace, at claude.com/marketplace/plugins/harvey, with an "Add to Claude" link. The listing's one-line summary reads "Answer legal queries, search vaults, and research," and its description presents the integration as a way to bring Harvey's legal intelligence into Claude.

The integration works through the Harvey MCP server, the component that makes Harvey's functions available to Claude as a set of named tools. According to the listing, the server supports three kinds of work. The first is general legal inquiries. The second is analysis over Vault projects. The third is research questions, and here the listing attaches a condition: research is supported for select knowledge sources, not for knowledge sources in general.

Five tools are listed for the server:

- Ask Harvey
- Ask Harvey About Vault Project
- Ask Harvey With Knowledge Source
- List Vault Projects
- List Knowledge Sources

The names fall into two groups. Three begin with "Ask Harvey," and their wording lines up with the three supported kinds of work: a plain form for general legal inquiries, a form that names a Vault project, and a form that names a knowledge source. The remaining two begin with "List" and cover the same two resources, Vault projects and knowledge sources, that the longer "Ask Harvey" names mention.